A finance analyst at a tutoring company, Mateo, sees billed output totals that look larger than the visible answers. He wants to know where the tokens went and which number the bill relies on.

In the beta Messages API of the Claude Platform, the usage object `BetaMessageDeltaUsage` has an `output_tokens_details` field, of type `BetaOutputTokensDetails` or null. It breaks output tokens down by category as a read-only decomposition for observability. One example is how many of the billed output tokens were spent on internal reasoning that may have been summarized before being returned.

`output_tokens` remains the inclusive, authoritative total used for billing. Mateo reconciles costs against `output_tokens`, and he reads `output_tokens_details`, when it is not null, to see how that total divides up rather than adding it on top.